**How much does `prefix_diff.py` actually know about which Claude models can read each other's thinking?**

Very little. With per-model `system` or `tools`, it handles one case on its own: a round trip through a model that doesn't run the prefix check, identified by its Claude API ID, passes when the return undoes the change. (The prefix check verifies that content before a replayed thinking block is unchanged.)

Beyond that, the script has no knowledge of which models read whose blocks. It flags the first switch, and it flags a return that replays new blocks from the other model, even in cases where the Claude API accepts the request. Treat those flags as leads and confirm them with the migration probe before calling them bugs.